**Aligning a transaction's fiat value with an invoice or bill**

A sub-transaction's fiat value in the TRES ledger may be missing, zero or different from the amount on the ERP invoice or bill, and then the record may stay partially paid after a match. With the user's explicit consent, the `tres-invoice-bill-matching` skill of the TRES Finance plugin can align that value. The arguments of the call are flagged "verify args at runtime", so the shape below may need checking through schema introspection. The mutation that does this is `setManualFiatValue`:

```graphql
mutation AlignFiat($id: String!, $newFiatValue: String!, $currency: String) {
  setManualFiatValue(id: $id, newFiatValue: $newFiatValue, currency: $currency) { success }
}
```